Keeping the Claude Agent SDK runtime of the commerce-agents shopping agent in step with the core is enforced by a comparison: the tools it registers are matched against `shopping_agent.tools.registry`. The same suite exercises those tools directly in-process, so no API key or other credential is required to run it. Running `pytest shopping-agent/runtime-agent-sdk/tests` executes these checks for the `shopping_agent_sdk` package.